A graduate student compares summaries from three vendors' models and uses a fourth model to score them. That scorer comes from the same family as one contestant, and his advisor asks whether the result is fair.

The concern is self-preference, as named in the audit checklist of the eval-audit-and-sweep skill in Anthropic's cwc-workshops repository ("Picking the Right Model" workshop). The checklist says that LLM judges, meaning models that grade other models' outputs, tend to prefer outputs resembling what they would have written. The check is therefore whether the judge is from the same family as any model under test. Two mitigations are given: use a judge from a different provider, or use a jury of judges from different families and take a majority vote. The student can swap in an unrelated judge, or score each summary with several families and keep the majority verdict.